Halfway through a session in which the agent is fixing checkout, the owner of a small online pottery shop thinks of a gift-wrap option and types the request right away. She wonders whether the checkout work will be left half done. If her project uses the example CLAUDE.md for Claude Code from Anthropic's repository anthropics/cwc-long-running-agents, its "One feature at a time" rule covers the case. Claude is told to work on exactly one item from `PROGRESS.md`, the project's handoff file, per session, and to finish it before starting another. Finished means tests passing and a screenshot verified. When the user gives a new task mid-session, Claude is to add it to `PROGRESS.md` and finish the current item first. The gift-wrap idea is therefore written down, and checkout is completed before anything else begins.